**Claude Code now shows `U+` codes where invisible characters are. That's only on screen, right? They won't end up in text I copy?**

They will. Since Claude Code 2.1.353, invisible characters are displayed as `U+` codes, and copied text includes those codes too. If you paste something from a Claude Code session, expect the `U+` codes to come along with it.

The change does not apply on third-party providers. Everywhere else, you can turn the behavior off by setting this variable:

```bash
CLAUDE_CODE_SHOW_HIDDEN_CHARACTERS=0
```

With that value set, Claude Code stops showing invisible characters as `U+` codes.